**Comparing the two components of the Barcode Generator plugin for Claude**

The Barcode Generator plugin on the Claude marketplace includes two components, and its listing describes them in different ways: one by the address it connects to, the other by the situations that call for it.

| Component | How it is described |
|---|---|
| Pagespool for Zint | It connects to api.pagespool.com. |
| barcode-generator | It is for use when a person needs a barcode, a QR code or a printable sheet of barcode labels. |

Pagespool for Zint has the shorter description, which consists of that connection alone. The description of barcode-generator goes further and supplies example cases. A shop or a market stall may need price labels. Someone keeping track of stock or equipment may need inventory or asset stickers. Numbered labels are another example.

Those triggers line up with what the plugin as a whole can make. A need for one barcode corresponds to its ability to output a single UPC, EAN or ISBN code in SVG format. A need for a QR code corresponds to the sign with a QR code. Beyond sheets of labels, the plugin's range also takes in Wi-Fi cards and labels for shipping cases.

The names are easy to confuse: Barcode Generator, with capitals and a space, is the plugin, while barcode-generator, in lowercase with a hyphen, is one of its two components.